A marketing coordinator is polishing a quarterly deck. He wants to give his bars some depth so they stand out, and to plot ad spend and sign-ups on one chart with a separate scale on each side.

The data-visualization skill in the `data` plugin of Anthropic's knowledge-work-plugins repository treats these two ideas differently. On 3D charts its rule is "Never," because they distort perception and add no information, so the bars should stay flat.

Dual-axis charts are allowed with caution. The skill warns that they can mislead by implying correlation, which in his case would suggest a link between spend and sign-ups. If he uses one anyway, the skill says to label both axes clearly.